Where the saved text goes after a Messages API stream breaks depends on the Claude model generation. Claude 4.6 and later take it in a user message, for example:

```text
Your previous response was interrupted and ended with [previous_response]. Continue from where you left off.
```

For Claude 4.5 and earlier, the client keeps everything received before the error, starts a new assistant message with it in a new request, and streams the remainder. Recovery picks up from the latest text block, since partial tool use and thinking blocks are unrecoverable. Streams using structured outputs or strict tools are resent instead. The new request is called a continuation request.